**Q: The report template for the initiating-coverage skill is a .md file, so I assume the finished initiation report comes out as markdown too. Right?**

No. Although `assets/report-template.md` is itself written in markdown, it tells Claude to build the finished equity research initiation report as a Word `.docx` file. The template belongs to the initiating-coverage skill in the equity-research plugin of Anthropic's anthropics/financial-services repository, and it opens with this note: "The actual report MUST be created using the DOCX skill. DO NOT generate markdown content."

The point is repeated in its list of critical requirements. One item says to use the DOCX skill to create a professional report with proper styles, headers/footers and formatting, and another, labeled "NO MARKDOWN", says again to produce a .docx file instead of markdown.